`aws-opentelemetry-distro`, the AWS Distro for OpenTelemetry (ADOT), handles CloudWatch log delivery in the archived riv2025-long-horizon-coding-agent-demo repository. The onboarding guide lists it at `>=0.13.0` and says it is required for `logger.info()` output to appear in CloudWatch. A second OpenTelemetry package, `opentelemetry-api` at `>=1.20.0`, is responsible for session ID trace propagation.